`org_api_key_limit_exceeded` and `workspace_api_key_limit_exceeded` are error codes that the Claude API's Update API Key endpoint (`POST /v1/organizations/api_keys/{api_key_id}`) can return. Both come with HTTP status 400. Each code is delivered as the value of `error.details.error_code` in the response body, so that field is what tells the two apart when the status number is the same.